Coverage of the `anthropic-thinking-prefix-mismatch` header is limited in two ways. This unpublished Claude API response header explains why a replayed thinking block failed the preserved-thinking check, but it gives the kind, pattern and changed path only for blocks that your own organization created; for other blocks it carries just the bare fact. It may also never reach you, because a partner cloud's proxy is not guaranteed to forward it. Read a missing header as "no diagnosis", never as "no break".